The Langfuse plugin for Claude Code is used by asking Claude for Langfuse tasks in natural language. Its marketplace listing gives five example requests: "Set up Langfuse tracing in my project", "Migrate my hardcoded prompts to Langfuse", "Query my recent traces using the Langfuse CLI", "Add a Langfuse experiment gate to my CI pipeline" and "How do I capture user feedback with Langfuse?". Langfuse is the open-source LLM engineering platform for tracing, prompt management and evaluation.